**Q: Total beginner here. Where in Claude Desktop do I turn on Blender support?**

Blender support in Claude Desktop comes as a connector, a link that lets Claude work with another application. Browse the connectors in Claude Desktop, search for Blender, and add it. That is only the Claude half of the setup, though. The Blender connector also requires an add-on installed inside Blender itself, and the two need each other to communicate. Install that add-on from the Blender MCP Server page, then start the connection from inside Blender each time you sit down to work.